The hackathon workspace at a robotics lab has never had a custom cap on Claude Opus 5.5, and the organizer wants to add one. Her script looks for the group's identifier in the workspace's rate limit listing and finds no matching entry.

The entry is missing because the workspace list endpoint of the Rate Limits API returns only overridden groups by default. Calling it with `include_inherited=true` returns the groups that limits can be set for, each with its `rate_limit_id`. In the Python SDK, with an Admin API key:

```python
client = anthropic.Anthropic()

for entry in client.organization.workspaces.rate_limits.list(
    "wrkspc_01JwQvzr7rXLA5AGx3HKfFUJ",
    include_inherited=True,
):
    print(entry.rate_limit_id, entry.models)
```

She picks the entry whose `models` contains `claude-opus-5-5` and uses that ID in the `POST` request that sets the limit. Setting limits isn't available on Claude Platform on AWS.